A team whose Claude Enterprise MCP tunnel was installed with a setup token may never have created a certificate by hand, since the tunnel stack's setup component made the certificate authority (CA) and keeps renewing the server certificate. One deadline still belongs to that team. The CA has an expiry, and the team has to replace the CA in time for it. Teams on the "your own CA" and "your own server certificate" options carry the same duty.